**Q: I seed conversations with a hand-written assistant reply in the middle of `messages`. Does the Claude Messages API treat that as prefilling?**

No. Position decides it: text that you write in an `assistant` message is a prefill only when that message is the very last entry in `messages`. Here the assistant turn is ordinary history, because a `user` message follows it:

```python
messages=[
    {"role": "user", "content": "Hello, Claude"},
    {"role": "assistant", "content": "Hello!"},
    {"role": "user", "content": "Can you describe LLMs to me?"},
]
```

A true prefill is something Claude continues from, and it sets how the reply opens, for instance in a fixed format or without a preamble. Claude 4.5 and earlier models that aren't retired on your platform accept it, and all other models return a 400 error.